Signing in with Claude is a Beta Service, which means that it is prerelease software. Anthropic provides it under your agreement with Anthropic, such as the Commercial Terms of Service, and under the Service Specific Terms. While the beta lasts, its endpoints, parameters, and behavior can change. The feature might not be suitable for production use.